# Review: a Windows managed settings draft for Claude Code on Claude for Government

An administrator submitted this registry file to connect Claude Code (early access in Claude for Government) to the agency gateway, on a network that inspects TLS.

```text
Windows Registry Editor Version 5.00

[HKEY_CURRENT_USER\SOFTWARE\Policies\ClaudeCode]
"Settings"="{\"forceLoginMethod\":\"gateway\",\"forceLoginGatewayUrl\":\"\",\"parentSettingsBehavior\":\"merge\"}"
```

**Wrong hive.** A value under `HKEY_CURRENT_USER` does not enable gateway sign-in, so users would be offered claude.ai and Claude Console rather than the **Cloud gateway** screen. Move it to `HKLM\SOFTWARE\Policies\ClaudeCode` and keep the name `Settings`. A different value name, a misspelled key, a wrong file path, or an already running Claude Code produces the same symptom, so exit and restart before retesting.

**Empty address.** Once the hive is fixed, a blank or missing `forceLoginGatewayUrl` makes the screen say `Gateway login is required by your organization's policy`. Enter the address, in the form `https://<claude-for-government-host>/gateway-api`, in this same document and restart.

**No `env` block.** Compare the draft with the sample managed settings, which include `"CLAUDE_CODE_DISABLE_NONESSENTIAL_TRAFFIC": "1"` in `env`. After restarting, run `claude doctor` before sign-in. The standard installer and npm installs should attribute disabled auto-updates to that variable, and "enabled" means `env` still has not arrived. WinGet, Homebrew, and Linux package installs report that the package manager handles updates instead.

**Inspection root.** If Claude Code does not trust the inspection's issuer, sign-in ends with `Could not verify the gateway's TLS certificate`. Install that root in the device's certificate store, or in a bundle that `NODE_EXTRA_CA_CERTS` names within these managed settings, ignoring the location given in the message. Then restart Claude Code.